Listing files works for the new hire on a veterinary appointment assistant, but she can't send a prompt to Claude. Her account holds `roles/claude.viewer`, which in Claude Models on Google Cloud (Anthropic managed) is read-only and covers just the `get` and `list` permissions on workspace resources.

The Google Cloud IAM role she needs is `roles/claude.user`, shown as Claude User. It keeps all that Claude Viewer allows and adds the ability to create and change workspace resources. Sending messages and counting tokens fall under it, and so does managing batches, files, skills and Claude Managed Agents resources. Someone with permission to change the project's IAM policy grants it on the project:

```bash
gcloud projects add-iam-policy-binding my-project-id \
  --member="user:newhire@example.com" \
  --role="roles/claude.user"
```

A new grant can take a moment to apply. Permissions checked on the Anthropic organization aren't included, since those come with `roles/claude.admin`.